# Questions and answers: what to delete, rename or recheck in C# v13 and Go v2

The Anthropic C# SDK v13 and Go SDK v2 use Claude API version `2026-10-21`, and some older credential workarounds are now unnecessary.

**My Go request sets a token and deletes the key header. Is the deletion needed?**
No. A credential option on a request substitutes for the client's credential during that request, so `option.WithHeaderDel("X-Api-Key")` can be dropped:

```go
client.Messages.New(ctx, params, option.WithAuthToken(token))
```

**Does C# still need `ApiKey = null` beside `AuthToken = token` in `WithOptions`?**
On `AnthropicClient` it doesn't: the credential in the modifier replaces the existing one, whichever kind that was. If the modifier passes none, the credential, `BaseUrl` and `ExtraHeaders` carry over to the copy, including when it returns new `ClientOptions`.

**Should I keep `option.WithConfigQuiet` in Go?**
Rename it to `option.WithConfig`. The two are now equivalent, and the quiet form is deprecated because the v1 warning that it hid no longer exists.

**Why did custom headers start appearing on my Go requests?**
`ANTHROPIC_CUSTOM_HEADERS`, like `ANTHROPIC_WEBHOOK_SIGNING_KEY`, now applies to any client from `anthropic.NewClient`. v1 consulted these two only when the environment and the on-disk profiles offered no credential.

**My gateway needs a token, and the API behind it needs a key. What stays?**
The token stays as the credential: `AuthToken` in C#, `option.WithAuthToken` in Go. The key moves to an `X-Api-Key` header, set with `ExtraHeaders` or `option.WithHeader` respectively. Since the Claude API expects one credential per request, the gateway should drop its `Authorization` header before forwarding.